A deputy general counsel reads through case histories written by several colleagues and finds that each one labels developments differently. He wonders whether there is a common set of headings to use.

The `matter-update` skill in the litigation-legal plugin of anthropics/claude-for-legal supplies one. When a user logs a development on a matter, the skill tells Claude to offer seven event-type categories: Procedural, Discovery, Substantive, Strategy, Risk re-assessment, Stakeholder and Administrative. If none of the seven fits, the user may enter a freeform type. The choice matters for the rest of the update, because Claude prompts only for the log fields that the event type is likely to affect. This structure serves the skill's stated aim of "two minutes of structured capture, no freeform drift."